`antwork-cadence` and `antwork-performance` are read-only analysis agents in the audit run by the Antwork plugin for Claude. `antwork-cadence` owns Cadence & Timing: posting frequency, gaps and clustering, whether posts hit the preferred posting times, and the scheduling backlog. `antwork-performance`, which the `antwork-audit` skill invokes, owns Performance: engagement totals, trends over time, top and bottom posts, and which platforms convert.